**Glossary: compaction terms on Claude Platform**

**Compaction.** The replacement of older conversation content with a concise summary. It gives long-running conversations and tasks a longer effective context by summarizing as the context window limit approaches. It also holds the active context down in size, which matters because response quality degrades as a conversation grows.

**Threshold compaction.** The automatic kind, also called compaction at a token threshold, currently in beta. The developer puts a token threshold on ordinary requests, and the API summarizes older context partway through a request once that threshold is reached.

**On-demand compaction.** The other supported kind, available alongside threshold compaction. The difference lies in who controls timing: here the developer decides when the summary gets written.

**Trigger threshold.** The input token count that sets threshold compaction in motion. When input tokens reach it, the server generates a summary of the current conversation, creates a `compaction` block, and then carries on with the response using the compacted context.

**`compaction` block.** The content block that contains the summary. It is created on the server and arrives as part of the response.

**Stateless round trip.** The way server-side compaction results travel. They are returned through the API response and sent back by the client with its messages.

**ZDR eligibility.** ZDR stands for zero data retention. Threshold compaction is eligible for it, with the exception that restrictions apply to Covered Models.